**Handling `cancel` in MCP elicitation**

`cancel` is one of the answers a remote Model Context Protocol (MCP) server can receive from Claude after sending an elicitation request, a form or link that asks the person for input during a tool call. It can arrive at once or when the tool call times out, and Claude may never have shown the request. On specification version 2026-07-28, the server should follow `cancel` with an ordinary result that says the request wasn't answered, so that Claude can tell the person.